**Q: Streaming works in my Go program, but where's the text inside each event? I want to print Claude's words as they arrive.**

The text is two type switches deep in the Anthropic Go SDK. First match the event against `anthropic.ContentBlockDeltaEvent`, an incremental update to a content block. Then match its `Delta` field against `anthropic.TextDelta` and read `Text`. Both levels use `.AsAny()` to reach the concrete type. Given a `stream` from `client.Messages.NewStreaming`:

```go
for stream.Next() {
	event := stream.Current()

	switch eventVariant := event.AsAny().(type) {
	case anthropic.ContentBlockDeltaEvent:
		switch deltaVariant := eventVariant.Delta.AsAny().(type) {
		case anthropic.TextDelta:
			print(deltaVariant.Text)
		}
	}
}
```

Other event types match no case here and print nothing. Check `stream.Err()` after the loop.